A Ready pod, on a Helm install of a Claude Enterprise MCP tunnel, is a pod that is connected to Anthropic. That makes pod status the check to use after you deploy a new connect token in response to a leak. Two conditions have to hold before you move on: no old pod is left, and each new pod is Ready. The same wait applies whether you switched to a new Kubernetes Secret yourself or a secrets tool wrote the token.